**The `running` status blocks both archive and delete**

`running` is the status of a Claude Managed Agents (beta) session whose agent is actively executing, and a session in that state can be neither archived nor deleted. The way out is the same for both operations:

1. Send a `user.interrupt` event by itself.
2. Wait for the status to change to `idle`, meaning that the agent is waiting for input.
3. Archive or delete the session.

An interrupt doesn't end a workflow run, so a session with an open run might still answer with a 400 error at step 3.